Priya handles customer support for a language-learning app. A subscriber has written in to say that a lesson page behaved strangely, and the description is too vague to act on. The company records user sessions in OpenReplay, and Priya would like to find the visit and watch it by simply asking in ordinary words.

The OpenReplay plugin for Claude, listed in the Claude Marketplace, supports this. According to its listing, it lets users query their OpenReplay data using natural language, meaning everyday sentences, and it lets them search user sessions and replay them.

Priya adds the plugin with the "Add to Claude" button at claude.com/marketplace/plugins/openreplay. She then describes in plain English the sessions she is after, searches for them, and replays the one that matches the subscriber's complaint to see what happened on the lesson page.